**Q: Notion's search endpoint looks through the full text of pages, right? I was going to use it to find a phrase buried in some meeting notes.**

No. According to the notion-api skill in Anthropic's claude-tag-plugins repository, `POST /search` in the Notion API matches titles only, so a phrase that appears only in a page's body will not be matched. If you leave `query` out, the call lists all objects accessible to you. The body has this shape:

```
{query, filter:{property:"object", value:"page"|"data_source"}, sort:{direction, timestamp:"last_edited_time"}, start_cursor, page_size}
```

The filter narrows results to pages or to data sources, the sort orders them by `last_edited_time`, and `start_cursor` with `page_size` handles paging.